A support team lead wants Claude to draft the next reply for hundreds of saved chat transcripts. In many of them the customer sent two or three lines in a row, and she has started writing code to glue those lines together.

That code isn't needed. In the Message Batches API (`POST /v1/messages/batches`), the `messages` parameter in each request's `params` holds the prior conversational turns, and the model generates the next message. Each turn is an object with a `role` and `content`:

```json
[
  {"role": "user", "content": "Hello there."},
  {"role": "assistant", "content": "Hi, I'm Claude. How can I help you?"},
  {"role": "user", "content": "Can you explain LLMs in plain English?"}
]
```

Claude models are trained on alternating `user` and `assistant` turns, and consecutive turns with the same role are combined into a single turn. One request can contain up to 100,000 messages.